**We lock down MCP servers with `managed-mcp.json`, but our frontend people want Claude in Chrome back in Claude Code. Possible without dropping the lockdown?**

Yes. Add this to each device's own managed settings, meaning an MDM-deployed plist, an HKLM registry key, or a system `managed-settings.json` file, whichever of those Claude Code selects on that device:

```json
{
  "allowClaudeInChromeWithManagedMcp": true
}
```

Users can then run the built-in Claude in Chrome server next to the fixed server set from `managed-mcp.json`. The setting needs Claude Code v2.1.282 or later, so check the versions your team runs.

Look at your denylist too. A `deniedMcpServers` entry for `claude-in-chrome` keeps blocking the server even with this setting turned on, so remove any such entry that applies to those users.